**Where the schema goes when a tool arrives in a system message**

An `input_schema` for a tool introduced mid-conversation doesn't sit directly on the block. Together with `name` and `description`, it goes under a `definition` key, and the object holding that key declares its type as `tool_definition`. That object is the `tool` field of a `tool_addition` block. This Claude Messages API format is in beta behind the `inline-tools-2026-09-15` header. A complete system message adding a shipment lookup looks like this:

```json
{
  "role": "system",
  "content": [
    {
      "type": "tool_addition",
      "tool": {
        "type": "tool_definition",
        "definition": {
          "name": "track_shipment",
          "description": "Look up the status of a shipment.",
          "input_schema": {
            "type": "object",
            "properties": { "tracking_id": { "type": "string" } },
            "required": ["tracking_id"]
          }
        }
      }
    }
  ]
}
```